# Design note: how mcpdo prints what a server sends

An MCP server controls much of the text that `mcpdo`, the experimental connection client in `@modelcontextprotocol/inspector`, displays. The client treats that text with caution in several places.

## Two formats

`--format text` is the default and is meant for reading. It uses ANSI styling on a TTY, and either `--plain` or the `NO_COLOR` variable switches the styling off. `--format json` targets scripts and agents and emits the pretty-printed payload without a `{ result }` envelope.

## Control characters

Control characters in server text could rewrite a terminal, so neither format lets them through raw. Human-readable output, which covers results, elicitation prompts and daemon errors, substitutes a visible stand-in: ESC appears as `␛`. JSON output escapes them as `\uXXXX`, which protects the terminal while a parser still recovers the original values unchanged.

## Event data

The `events/*` commands, available on modern (2026-07-28 or later) connections whose server advertises the Events extension, add their own checks. Payloads are considered untrusted and are printed only as JSON. In `events/stream`, every `event` line labels its payload by comparing it with the type's schema:

* `valid`: it matched.
* `invalid`: it did not, and a `payloadError` accompanies the label.
* `unchecked`: the third possible label.

This validation is not specific to `mcpdo`. It comes from the subscription engine that also serves the Inspector TUI and web client, which likewise supplies de-duplication by `eventId` and reconnection from the last cursor.

Event type definitions are checked too. `mcpdo @my-server events/list` gathers types from every page, omits any whose `x-mcp-header` annotation is invalid, and names the omitted ones under `excluded`.